An all-clear footer on a renewal alert report shows only that the agent ran; work may still be outstanding. There are three ways a contract can stay out of the report: it is absent from the contract lifecycle management system (CLM), it is tagged wrongly, or its notice window has already passed and the metadata does not show it. The README of Anthropic's Renewal Watcher template, in the anthropics/claude-for-legal repository, sums up this warning as "quiet weeks are not clean weeks."